**Python plots work, but R won't run**

A psychology graduate student uses Claude Science in Claude, with code running in Anthropic's cloud. Cleaning her data in pandas and plotting in Matplotlib worked immediately, but her advisor's analysis is written in R and she can't get it going.

In the cloud, NumPy, pandas, SciPy, Matplotlib, and other common scientific packages are ready to use, which explains the easy start. To check whether a particular package is there, she can ask Claude in a chat. Using R, or installing more packages, takes one setting: **Use the internet while making files**, which some accounts call **Allow network egress**. If her lab is on a Team or Enterprise plan, an Owner controls that setting, so she has to ask the Owner to turn it on.